**Questions and answers: fitting a catalog to Claude Commerce Agents**

Anthropic's anthropics/commerce-agents repository sorts records into plain products, families (records with `options`) and variants (the individual option combinations within a family).

*My parent records cannot be bought, only their children. What maps to what?*
The parent supplies the family's id and content, with its variation attributes as options. Each child is a variant with id, price, stock, option values and parent id. Standalone products are plain.

*My shopping feed has only purchasable SKUs with a group key. Where is the family?*
You synthesize it. Use a prefixed group key as the id, take the title and image from the first row, collect options from the rows, and make details resolve that id. A row with no group is plain.

*Every product on my platform has variants, even when there is just one.*
Serve a one-variant product as plain, under the variant's id and with no options.

*Which field holds a variant's id?*
The same one that holds a product or listing id. Families and variants share a namespace, so prefix the family id if a parent's platform id can equal a child's.

*Will a filter like size = king work?*
Yes. Search matches option values along with attributes. It returns families, though a backend that has resolved every option from the query may return the variant.

*What about bundles, built-to-order goods and menu modifiers?*
They are not variants. The backend prices them from choices sent as request attributes or through your own cart extension.

*And goods priced by measured weight?*
Quantity counts whole units, so offer fixed packs, which may be variants.